After building an agent on Claude Managed Agents with Anthropic's launch-your-agent skill, a user may want to close out the work or check on the agent's status, either right away or much later. One Claude Code command covers this by giving a recap of every primitive now owned, a refreshed overview page and suggestions for the next 1–2 upgrades. That command is `/wrap-up`, the companion skill kept in `.claude/skills/wrap-up/`.